The Claude Partner Network distinguishes two partner roles. Resellers sell Claude to their customers and hold the commercial relationship with those customers. Services partners help customers deploy Claude and build with it. Anthropic, which described the two roles when it announced the network's reseller program in Japan and Korea, noted that many partners do both.